Priya runs marketing for a small outdoor-gear shop. For every new product she prompts Claude three times by hand, guessing which angles to request. The orchestrator-workers pattern in the Claude Cookbook tutorial (published December 19, 2024; Python 3.9 or higher, `anthropic` package) removes the guessing. A central LLM, the orchestrator, decides at runtime which subtasks suit the input, and worker LLMs write one each.

The tutorial's example makes one call to its `FlexibleOrchestrator` instance:

```python
results = orchestrator.process(
    task="Write a product description for a new eco-friendly water bottle",
    context={
        "target_audience": "environmentally conscious millennials",
        "key_features": ["plastic-free", "insulated", "lifetime warranty"],
    },
)
```

That request produced three outputs, printed as Approach 1: TECHNICAL-SPECIFICATIONS, Approach 2: LIFESTYLE-EMOTIONAL and Approach 3: BENEFIT-PRACTICAL. Each followed the type and description that the orchestrator had chosen. The cost is N+1 LLM calls, one orchestrator plus N workers, so a single-output task doesn't justify the pattern.